**We run three products on one Anthropic account. How do I stop one team from burning through everyone's Claude API budget?**

Use Workspaces in the Developer Console, Anthropic's web interface for the Claude API. Workspaces were added on September 10, 2024, and they let an organization set custom spend limits or rate limits, so you can put a cap on each product. They also let you group API keys, track usage by project, and control access with user roles. For your setup, create a Workspace per product, group that product's API keys in it, give it a spend or rate limit, and use roles to decide who has access.